Prepare two tools before checking a Claude Managed Agents (beta) agent against "Secure your Managed Agents deployment". Configure the `ant` CLI for the workspace that holds the agent, since the agent is read through it. Then make sure Claude Code is current, upgrading if needed:

```bash
claude update
```

With both in place, run the subcommand of the `claude-api` skill bundled with Claude Code:

```text
/claude-api managed-agents-secure
```